**Q: Typical response deadlines in `demand-draft`?**

The `demand-draft` skill in the litigation-legal plugin of Anthropic's claude-for-legal repository names three common response windows, meaning the time a recipient is given to comply with a demand letter. It lists 14 days for payment demands, 30 days for cure, and 7 days for cease-and-desist. The skill presents these as common figures only, and it warns that the contract or protocol may set the window. The question it has Claude raise with the user is what is reasonable given the claim, and the answer is settled matter by matter.